**Prompt cache tokens in Claude Code's traced input count**

Prompt cache tokens are included in the input token figure that Claude Code records on its traces as `gen_ai.usage.input_tokens`. That field belongs to the `gen_ai.usage.*` group, which version 2.1.331 added together with `gen_ai.response.model` and `gen_ai.operation.name`. All of them are found on the trace spans named `claude_code.llm_request`.